**Q: Claude built a spreadsheet with the code execution tool. How do I get the file out? Can the same mechanism handle my inputs?**

The Claude Files API handles both directions. For output, it lets you download files that the code execution tool creates, and also files created by skills (Agent Skills, the reusable packages of instructions that Claude applies to relevant tasks). Your spreadsheet falls under the first case.

For input, you upload a file one time and then refer to it by its `file_id` in later requests. If ten follow-up questions concern the same dataset, each request can carry the `file_id` in place of another copy of the file.